**The error says "`resources` are not supported with self-hosted environments." So I should strip every resource from my Claude Managed Agents session, right?**

Strip the `file` and `github_repository` entries, but a memory store can stay. The message reads more broadly than the rule. A `self_hosted` environment, where tools run on your infrastructure, accepts exactly one resource type: `memory_store`. The other two types produce a 400 with this text:

```
Environment env_... is a self-hosted environment. `resources` are not supported with self-hosted environments.
```

Two platform exceptions apply: self-hosted sessions on Claude Platform on AWS and on Claude Models on Google Cloud (Anthropic managed) can't use memory stores. For files and repositories, pass pointers in session metadata and fetch or clone them yourself before dispatch.